Marta, a freelance web designer, likes to talk through site problems with Claude while tidying her studio. Whenever she needs to share a long link, she spells it out letter by letter or opens a fresh chat and explains everything again.

Neither step is needed. Claude's voice mode, a beta feature for spoken conversations on all plans, lets her move between speaking and typing inside one conversation. The earlier context carries over, so nothing is lost in the switch. On the web or Claude Desktop, she clicks "Stop" in the lower right corner of the chat window, types the URL or code snippet, then taps the sound wave symbol to resume talking. The reverse also works: a chat that began at the keyboard can continue hands-free.